**So if we try the customer service pilot that Anthropic describes for retailers, what kinds of questions does the assistant take on? And what happens when a shopper has something messy?**

Messy cases go to people. In the AI-powered customer service and support pilot from Anthropic's Enterprise AI Transformation Guide for Retail, complex issues route to human agents, while virtual assistants handle routine inquiries. The guide lists these routine categories:

- order tracking and status
- product information and sizing guidance
- store locations and inventory availability
- return policies and initiating a return
- account management
- gift card inquiries

A question about where an order is or which size to buy would fall to the virtual assistant under this design.